Before Claude Code v2.1.210, connecting a terminal to a background session at the wrong moment could end in `job not found` or `still starting`, because the background service was still coming up or reconnecting. That release replaced the failure with a wait. If the session finished while the connection was being made, the user was now told that it exited, and a window resized during a slow connection took effect when the connection completed. All three fixes applied to the `claude attach` command, part of the research-preview agent view feature.